A one-line final-answer instruction lowers an agent's output tokens and its cost. Anthropic tested this on a 20-issue triage job running on Claude Sonnet 5, with prompt caching on and thinking left at the model's default. The original instruction asked for two lines, a label and a summary. Replacing it with a one-line format used 39% fewer output tokens and cost 13% less per run, taking the mean of three runs per instruction at list prices.